**Which issuer URL do I register for an EKS cluster, and can all my clusters share one?**

*We run several EKS clusters in one AWS account and want their pods to reach the Claude API with projected service-account tokens.*

They can't share, because every EKS cluster has its own unique OIDC issuer. For Workload Identity Federation with projected tokens, you register that URL with Anthropic as a federation issuer, one for each cluster. The AWS CLI prints it:

```bash
aws eks describe-cluster \
  --name <cluster-name> \
  --query "cluster.identity.oidc.issuer" \
  --output text
```

Expect output resembling `https://oidc.eks.us-west-2.amazonaws.com/id/6FA42E7BFDE8549CB...`. Run the command once per cluster name. The registered URL must be an exact match for the `iss` claim in that cluster's tokens.